`GET /v1/organizations/rbac_roles/{rbac_role_id}` reads one custom role in a Claude Enterprise organization, and the same path followed by `/permissions` returns what that role grants. Feed these Admin API endpoints the IDs found in a group's `role_ids` field to learn what the group gives its members. Some IDs may come back as 404: groups are shared across the parent organization, each organization has a separate role catalog, and a role owned by a different organization under that parent is not returned for your key.